**When can a resuming request make new context edits?**

*Long agent turns on the Claude API, context editing enabled, plus the Resumable Messages beta. I need the exact trigger for new edits in the middle of a turn.*

A server tool result is the trigger. Resumable Messages lets you continue a paused turn by sending back a token whose `type` is `available`. A request carrying such a token repeats the context edits that were made earlier, and it makes new ones only after a server tool result. A turn that pauses and resumes several times with no server tool result keeps the same edits throughout, so don't count on the act of resuming to bring new edits.